A freelance translator is thinking of having Claude build her a glossary tool through a no-code builder. Before she starts, she asks a practical question: once the thing exists, where does it actually run?

For apps made with Caffeine, the AI app builder offered as a connector in the Claude marketplace, the answer is the Internet Computer, abbreviated ICP. Caffeine deploys every app it builds onto ICP. Caffeine's listing describes the Internet Computer as "a sovereign, serverless cloud that stays under your control," and it presents the offering as a whole as "Tamperproof, sovereign infrastructure for AI-built software." Those descriptions are Caffeine's own claims. The practical consequence for the translator is that her glossary app would be placed on ICP by Caffeine, and she would have no server to set up.